Every time Mei, a marketing coordinator, opens a new thread with Claude in her Slack channel, she pastes the same two lines first: be brief, and put summaries in a table. She keeps them in a text snippet so she doesn't have to retype them.

Claude Tag can hold these preferences for her in channel memory, the record of what Claude learns in a channel that later threads build on. She tells Claude how the channel should behave and asks it to remember:

```text
@Claude remember for this channel: keep replies short, and format digests as tables
```

Later sessions in that channel start from what she saved, so the pasted preamble is no longer needed. She should send the message in the channel whose behavior she wants to set, since the channel keeps its own memory.